Reviewing a teammate's pull request, Dmitri asks a direct question: if the agent goes looking, can it find the credential that lets the deployment claim work?

For the Cloudflare Worker self-hosted sandbox demo in anthropics/claude-quickstarts, the README says no. The environment key, which is the credential used to poll the self-hosted environment's work queue, stays in the Worker and the Durable Object, and both are code the developer wrote. The agent has no route to it: its `bash` tool is a stub, and its filesystem is only a `Map` held in the Durable Object. In describing where the key lives, the README adds that "No org API key is involved anywhere." This differs from the repository's baseline `docker/` demo, where the environment key is present inside the containers and an agent can read its container's environment.